**Questions and answers on transcripts, hooks and messages in Claude Code 1.0.x**

*How could a user see which model wrote a reply?*
Claude Code 1.0.112 made transcript mode show the model used to generate each assistant message. At that version the transcript opened with Ctrl+R.

*Why did Ctrl+R later stop opening the transcript?*
Release 1.0.113 reassigned the transcript toggle to Ctrl+O. Ctrl-R became a bash/zsh-style history search for recalling previous commands in 1.0.117, and it appears again in the notes for 2.0.0.

*What happened to piped input?*
It was deprecated for interactive mode in 1.0.113.

*What changed for SessionEnd hooks?*
The SessionEnd hook was introduced in 1.0.85, and 1.0.112 gave it `systemMessage` support.

*Could spinner tips be turned off?*
Yes. The `spinnerTipsEnabled` setting, also from 1.0.112, exists for that purpose.

*Was there a way to switch off thinking for a short time?*
From 1.0.115, typing `/t` in the prompt temporarily disabled thinking mode.

*What did SDK developers get for handling messages?*
Version 1.0.86 put UUID support on all SDK messages and added `--replay-user-messages`, which replays user messages back to stdout. Streaming of partial messages followed in 1.0.109 with the `--include-partial-messages` flag. To prevent duplicate messages, 2.0.5 added `SDKUserMessageReplay.isReplay`.

*When could SDK code define its own tools?*
Custom tools as callbacks were added in 1.0.94.